**Finding the published copy of a member's skill or plugin in Claude**

To roll out a member's skill or plugin to a whole organization on a Claude Team or Enterprise plan, an Owner must pick the right row once the member has published it. Organization-wide access is configured on the published copy. It can be recognized by what it lacks: it carries no **Member** mark. The Owner looks for it in **Organization settings > Plugins**, or in the **Inventory** tab when the settings show a single **Plugins & skills** page.